Students on a coding-practice site click a help button, and the site always sends Claude the same line: "Can you fix my code?" Each workspace holds a dozen files, and the request says nothing about which one is broken or how.

The site already provides the text editor tool (`str_replace_based_edit_tool`), which lets Claude view and modify text files through the Messages API. What needs work is the prompt. A request to fix or modify code should be specific about which files to examine or which issues to address, since clear context helps Claude identify the right files and make appropriate changes.

A better version reads: "There's a syntax error in my primes.py file that prevents it from running. Can you fix it?" It names the file, the kind of problem and the symptom. The developer can fill those details into the button's prompt from the student's last failed run.